The bash tool in the Claude API, declared as `{"type": "bash_20250124", "name": "bash"}`, lets Claude request shell commands that the calling application runs. Its definition has a fixed input-token cost that depends on the model. On Claude 4.7 and later models, and on Claude Mythos Preview, including the definition adds 325 input tokens to a request. On Claude 4.6 and earlier models, the same definition adds 244 input tokens.